A travel-booking company has teams on both AWS and Google Cloud, plus a prototype that calls Anthropic directly. All three groups want their itinerary agent's scripts to execute on company machines, and the architect needs to know where that works and how mature it is.

Self-hosted sandboxes in Claude Managed Agents move tool execution into infrastructure you control. They are in beta on every model, and each platform that offers them does so in beta:

| Platform | Status | Models |
| --- | --- | --- |
| Claude API | Beta | All models |
| Claude Platform on AWS | Beta | All models |
| Claude Models on Google Cloud (Anthropic managed) | Beta | All models |

Every Claude model available in Managed Agents is supported, and the model is configured on the agent. The Google Cloud team has one extra job: it writes its own worker, the process that runs tool calls, which calls the Environments Work endpoints.